Reviewing a colleague's draft, a backend lead asks what a route that creates a shipment should check first, what it should send back, and how listeners learn of the new record.

The sample TypeScript REST API in Anthropic's Code Modernization Playbook shows one arrangement. Its real-time creation route chains authentication, schema validation and rate-limiting middleware before the handler:

```typescript
this.router.post('/api/v2/shipments',
  this.authenticate,
  this.validateRequest(ShipmentSchema),
  this.rateLimit,
```

Inside a try block, the handler creates the shipment and returns HTTP 201 with the new `id`, `status: 'CREATED'`, a `trackingUrl` and `_links` holding `self` and `events` paths. It then broadcasts a creation event on an event bus for real-time notifications:

```typescript
this.eventBus.broadcast(shipment.id, {
  type: 'SHIPMENT_CREATED',
  timestamp: new Date().toISOString(),
  data: shipment
});
```

Errors go to the catch block, which calls `this.handleError(error, res)`.